An export that pages through Claude Enterprise local sessions for more than a day can miss some, specifically those whose earliest retained activity is about to pass the retention period. The requests still succeed, since stale cursors are accepted, but the server judges them by the retention boundary now in force. This is why a walk of the Compliance API endpoint `GET /v1/compliance/apps/sessions/local` has a 24-hour completion window, counted from when the walk starts.